**A 400 error caused by a custom tool name in Managed Agents**

When an agent update or a new session is rejected with a 400 error in the Claude Managed Agents beta, check the names of the custom tools. For an update, the agent's own tools matter. For a session, the agent it runs and every agent in either `predefined_agents` list (under `subagents` or `workflows`) count. Any name beginning with `ant__` causes the failure, because that prefix is reserved. Updates keep failing until `tools` is sent without the name, so when enabling dynamic workflows (`multiagent_20261001` type, not on Amazon Bedrock), include the rename or removal in that same request.